A 3D-printing service runs Claude in two modes. Overnight, an agent inspects uploaded models through rapid tool calls. By day, an operator chats with it, starts a test print and returns later. The developer asks how long reused input stays discounted.

The Claude prompt cache has a default lifetime of 5 minutes. That suits the overnight loop, whose turns are seconds apart, so the discount applies to most tokens on every turn.

For the daytime chat, she counts the gaps between consecutive requests. The 1-hour duration fits once about 1 gap in 20 falls between 5 minutes and an hour and few gaps run longer; it costs 2x the input price to write instead of 1.25x. On Claude Fable 5.2, Claude Fable 5.1, Claude Opus 5.5 and Claude Sonnet 5.5, keeping the 5-minute cache warm with extra requests can cost less.